**The one-profile limit in Linked billing and the extra profile it calls for (Claude Platform, beta)**

The one-profile limit means that each customer organization can be linked through only one of your user profiles. Linked billing, in beta on Claude Platform, connects a customer's Claude organization to a profile so that you can bill Claude API requests to that organization. The limit matters for products that already keep a profile per person, where several people may work for the same customer. Anthropic recommends creating a further profile that stands for the customer's organization and linking that profile.